Tomás tests a desktop audio tool on a spare Mac that nobody else touches. He starts a run, goes for coffee, and comes back to find Claude paused, asking whether it may take over the whole screen.

That question comes from computer use in the Claude Code CLI, which lets Claude operate apps on macOS (Pro, Max and Ultra plans; public beta on Team and Enterprise). On macOS 15 or later with Claude Code v2.1.340 or later, Claude works in the background. When background work needs the entire screen, Claude asks for full control, unless an earlier approval still applies.

Since Tomás doesn't need the screen, he can remove that question. In his session he runs:

```text
/config
```

He then changes **How Claude uses the apps you allow** to **Full control**, and Claude takes full control without asking. Other visible apps are hidden while it has full control.